**Q: When someone clicks an item in my MCP app widget and I want Claude to react, I send the message with the "user" role even though my code wrote it. Is that right?**

Yes. With the `App` class from `@modelcontextprotocol/ext-apps`, `app.sendMessage({ role, content })` takes `role: "user"` because the widget speaks on the user's behalf. According to the `build-mcp-app` skill in Anthropic's `mcp-server-dev` plugin, the call injects a visible message into the conversation and Claude responds to it. This is how actions in the widget become conversation turns. The content is an array of text blocks in the form `[{ type: "text", text: "..." }]`:

```js
app.sendMessage({
  role: "user",
  content: [{ type: "text", text: "User selected order #1234" }],
});
```